**Worked example: following the artifacts through one project**

In "A field guide to Claude Fable 5: Finding your unknowns" (July 6, 2026), Anthropic's Thariq Shihipar describes how documents produced at one stage of a Claude Code project feed the next. Suppose a developer has finished planning a feature and holds two artifacts, a spec file and a prototype.

**Handing off.** Satisfied with the plan, the developer opens a new session, passes both artifacts to the prompt and asks an agent to implement the feature. Shihipar works this way because it gives Claude a fresh context window while keeping everything compiled during planning.

**Expecting surprises.** Shihipar warns that unknown unknowns, the things nobody has considered at all, survive any amount of planning. Partway through, the agent may come across an edge case in the code and need a different tack. So the developer adds a third, temporary artifact, a notes file in `.md` or `.html` form where Claude Code tracks its decisions and from which both can learn for the next attempt:

```
Keep an implementation-notes.md file. If you hit an edge case that forces you to deviate from the plan, pick the conservative option, log it under 'Deviations', and keep going.
```

Under this instruction, an edge case leads to a conservative choice, an entry under "Deviations" and continued work.

**Getting approval.** After implementation, the developer needs buy-in. Shihipar recommends pitch and explainer artifacts here. Reviewers who start out with the developer's original unknowns come to understand the work faster. Experts who want evidence that the unknowns and common failure points they would have anticipated were handled can approve it faster.